The owner of a neighborhood yoga studio has a booking site built by her nephew, and members now ask for accounts where they can sign up, sign in and get back in when they forget a password. Her nephew works in Claude Code and has the Ory Agent Plugin installed. The skill that fits is `ory-auth-setup`. According to the plugin's marketplace listing, it sets up a complete authentication system using Ory Network, with Ory Elements as the UI layer, meaning the screens that members see. The skill's description says to use it whenever a user wants to add features such as login, registration, account recovery or email verification. Those match the studio's request: registration for new members, login for returning ones, account recovery for forgotten passwords, and email verification for the addresses members enter.